Samir, a school timetabling officer, authorizes Claude in the browser, pastes the gateway token from his admin into the panel in Outlook, and sees "Connection failed".

In the Claude for Microsoft 365 add-in, with sign-in through the Enterprise Admin Console, this means the add-in has the organization's settings but can't connect to the provider, the gateway or cloud service that receives prompts.

Samir selects "Copy error details" and sends the text to his admin, who looks the error up in the troubleshooting guidance for third-party platforms. Because the school uses a gateway, the admin also checks CORS: the gateway must allow requests from `https://pivot.claude.ai`, including the `authorization` header. If Samir needs to enter another credential, such as a corrected token, he selects "Go back".